After a week of load testing, a film post-production studio has hundreds of throwaway Cowork sessions in its listings. The developer wants to script their removal with the Compliance Access Key, plus an undo step in case a real one gets caught.

The Compliance API's session endpoints, available to Claude Enterprise organizations, support neither. They are read-only for local sessions (on users' machines) and remote sessions (in the cloud), so the test sessions have to be filtered out on the studio's side. Remote sessions can still disappear in other ways, for instance when the chat, scheduled task or project behind them is deleted. From then on the remote session endpoints omit the session, the messages endpoint returns 404 Not Found, and the Compliance API cannot recover the transcript. Only an earlier export preserves it.